**Q: If an allow arrives for a paused Managed Agents tool call and a deny follows a second later, the deny wins as the safer and more recent answer, right?**

Not in the TypeScript reference custom tool loop for Claude Managed Agents. A paused call is answered with a `user.tool_confirmation` event whose `result` is `"allow"` or `"deny"`, and the loop treats the first such event processed for that call as the decision, no matter who sent it. In your example the allow stands. An allow also ends any approval prompt that is still open for the call.

Since the sender doesn't matter, a script that can use an API key, a Claude API access token or a self-hosted worker's cloud credentials can approve its own call. Keep all three kinds of credential out of scripts' reach.